**Steps for giving a Claude plugin to named teammates**

Putting your plugin into specific colleagues' plugin lists takes two steps on a Claude Team or Enterprise plan, and you can do them in claude.ai or in the desktop app. First, find the plugin among your plugins (claude.ai/customize/plugins/yours) and open the share dialog. Second, enter each colleague's name or email address and confirm. The dialog opens from either of two places, the top of the plugin's page or the plugin's menu in the list, and the item is labeled **Share** in both.